Mid-conversation system messages are what turn an orchestration mode on and off in a Claude API session. An orchestration mode is a session-level switch that makes parallel subagent fan-out the default for substantive tasks. The top-level `system` field is never edited when the mode changes, so the cached prompt prefix stays intact. The approach works only with a model and platform that support mid-conversation system messages.